**I run a lab and have used planning frameworks before. My reading is that the Skill 9 Meta-Framework in Anthropic's bio-research plugin expects you to reassess the planning method too, not only the project. Do I have that right?**

Yes. The first-year plan in the Skill 9 Meta-Framework, part of the scientific-problem-selection skill, ends with evaluating the process and refining it, so the workflow itself comes under review. Three steps accompany that one. You execute the planned project. You turn to the frameworks from Skills 1-8 when you get stuck. You also update the living documents, the planning outputs meant for ongoing use, such as the decision tree and the risk matrix.